The media-rich custom meeting app appears as Scenario 2 among the macOS Meeting SDK scenarios of the Zoom plugin, the partner-built Claude plugin hosted in the GitHub repository anthropics/knowledge-work-plugins. It relies on custom UI to provide a branded layout and controlled tool access. Share, annotation and immersive features are integrated into the app. A default UI fallback is retained as well, with release safety given as the purpose.